Create Skill and List Skills share a trait that sets them apart from the rest of the Skills API on Claude Platform: their path has no parameter.

```
POST /v1/skills    (Create Skill)
GET  /v1/skills    (List Skills)
```

The other six operations all include the skill's `{id}` in the path. Those six are Get Skill, Delete Skill, Create Version, List Versions, Get Version and Delete Version.